An outside consultant tells Hana, the IT lead at a logistics company, that an artifact he worked with last week now behaves differently for him. She wants to know which employee changed something. Three activity types in the Claude Compliance API (`GET /v1/compliance/activities`) name the acting member as the actor, meaning the one who performed the action.

`claude_artifact_invite_created` appears when a member invites an email address outside the organization to an artifact, and also on a re-invitation. `claude_artifact_invite_role_updated` appears when a member changes the invitation's access level, whether the invitation is still pending or already accepted. `claude_artifact_invite_revoked` appears when a member withdraws the invitation, which removes any access it granted. Hana passes these names in `activity_types[]`. All three are recorded in the artifact owner's organization.